**Q: Why does the Claude for Manufacturing plugin have a whole skill just for reading incoming quote requests?**

The customer-inquiry-intake skill exists because a request for quotation (RFQ) has no standard format when it arrives. Its reference file, arrival-formats.md, states this directly: "There is no standard format, and that is exactly the problem this skill exists to solve." A request might come as a PDF package, a spreadsheet, a portal export, a phone photo or a forwarded thread.

The same file gives a second reason, which concerns who does the work today. It describes pulling the details out of these requests as mechanical, high-volume work, and says it is currently done by the most expensive person in the department.